**Ending a unit of work in a self-hosted environment**

When a work item in a Claude API self-hosted environment has to be halted, the caller can have it wind down gracefully or force it to shut down. Both outcomes come from the same request: a POST to a path that contains the environment's ID and the work item's ID and ends in `/stop`. Written out, the route is `/v1/environments/{environment_id}/work/{work_id}/stop`, and the operation is the beta endpoint named Stop Work.